**Strict mode, no default exports, zod at trust boundaries**

Strict mode, a ban on default exports, and zod at every trust boundary are the three TypeScript requirements that one sample skill gives to a Claude Managed Agents coding agent. They appear together as the first bullet of a `SKILL.md` file:

```markdown
- TypeScript: strict mode, no default exports, zod at every trust boundary.
```

That bullet belongs to `backend-conventions`, a skill of house rules for a backend monorepo. It ships with the `coding-agent` example under `examples/managed-agents/coding-agent` in Anthropic's GitHub repository anthropics/terraform-provider-anthropic.